At a mid-sized publisher, every announcement about Claude Cowork has come from the central IT group, and staff in editorial, sales, and finance have mostly ignored them. Marcus, who leads the rollout, suspects that people would listen more to a colleague who shares their daily work.

The approach he is describing is a champion program. In a Cowork rollout, a champion program means recruiting department champions and equipping them to drive adoption from inside each team. Marcus would find someone in editorial, someone in sales, and someone in finance, and give each of them what they need to lead their colleagues.

To get started, he opens the "Set up and govern Cowork" page on Claude Academy, finds "Establish champion program" under "Train your team," and follows the "Build your program" link.